**Q: I opened one of the Zoom Windows Meeting SDK feature headers and it's a wall of classes. Which ones matter, and which am I supposed to subclass?**

Look for two interfaces. The one named `I[Feature]Event` or `I[Feature]CtrlEvent` holds the callbacks, and the one named `I[Feature]Controller` holds the actions and queries. For audio, these are `IMeetingAudioCtrlEvent` and `IMeetingAudioController`.

You subclass the event interface. Your listener class inherits from it and must implement all of its pure virtual methods, including ones you have no use for. The SDK architecture guide in the Zoom plugin (anthropics/knowledge-work-plugins) also advises adding logging so you can see when events fire, as in this override:

```cpp
void onMuteOnEntryStatusChange(bool bEnabled) override {
    std::cout << "[AUDIO] Mute on entry: " << bEnabled << std::endl;
}
```